A tabletop-game narrator app on Claude Fable 5.1 summarizes old scenes in a side request while play continues, then swaps the summary in and keeps the last few turns. The team is not using any compaction beta. After each swap, the kept turns' reasoning no longer validates.

Under preserved thinking, those `thinking` blocks were signed against history that has now been replaced. Without the `compact-2026-09-04` beta, no append-only client-side form exists for keep-tail compaction, background compaction or the other recurring (tier 3) causes. Two ways of coping remain: send `drop_block` from the swap onward, so the Claude API drops mismatched thinking where it would otherwise fail the request, or strip the thinking from the kept turns.

Dropped blocks aren't billed, but re-creating that reasoning can increase output tokens. The recommended shape is simple compaction, done synchronously.